Tanapat Ratana, who led Rakuten's Applied AI Group, designed an agent that investigates production exceptions, delivers root cause analysis to Slack and self-improves from feedback. According to Yusuke Kaji, Rakuten's General Manager of AI for Business, speaking with Anthropic about Claude Managed Agents, Ratana distributed the agent across teams. Non-engineers such as product manager Shoko Sakamoto could then set it up on their own products without depending on the engineering team.